Get Session Thread on Google Cloud (Anthropic managed) fetches one thread of a Managed Agents session (beta) through `claude.googleapis.com`. The URL includes the Google Cloud project, the `global` location and the workspace ID, followed by `/invoke/` and the usual session and thread path. The bearer token comes from `gcloud`.

```bash
curl https://claude.googleapis.com/v1/projects/$ANTHROPIC_GOOGLE_CLOUD_PROJECT/locations/global/workspaces/$ANTHROPIC_GOOGLE_CLOUD_WORKSPACE_ID/invoke/v1/sessions/$SESSION_ID/threads/$THREAD_ID \
    -H 'anthropic-version: 2026-10-21' \
    -H 'anthropic-beta: managed-agents-2026-04-01' \
    -H "Authorization: Bearer $(gcloud auth application-default print-access-token)"
```